**Pre-release checklist for a service that must not receive batches of tool calls**

A backend whose handler processes one tool call per Claude API response has to turn off parallel tool use, the default behavior that lets Claude request several tools in a turn. Confirm each item before shipping.

1. **The request gained one argument.** In the Python SDK, `model`, `max_tokens`, `tools` and `messages` stay as they were, and `tool_choice` is added:

```python
client = Anthropic()

response = client.messages.create(
    model="claude-opus-5-6",
    max_tokens=1024,
    tools=tools,  # the service's existing tool definitions
    tool_choice={"type": "auto", "disable_parallel_tool_use": True},
    messages=[{
        "role": "user",
        "content": "What is the weather in San Francisco and New York?",
    }],
)
```

   Even this two-city question now draws no more than one call from `claude-opus-5-6` in the response.

2. **The flag is nested.** It appears within `tool_choice`, never at the top level of the request.

3. **The handler accepts zero calls.** Under type `auto`, a text-only answer remains possible.

4. **Endpoints that need a guaranteed call use a capable model.** Claude Opus 5 supports forced tool use, so `model="claude-opus-5"` with `tool_choice={"type": "any", "disable_parallel_tool_use": True}` produces exactly one call. Models that lack forced tool use respond to `any` with a 400 error.

5. **Sibling services use their own SDK's spelling.** A Go or C# client writes `DisableParallelToolUse`. A PHP or Java client writes `disableParallelToolUse`. Python keeps `disable_parallel_tool_use`.